Alistair, a researcher in Leeds, has typo marking working in his Claude Code prompts, but three things annoy him: it runs aspell although he prefers hunspell, it flags his British spellings, and he dislikes the underline's shade.

All three are adjustable in the `spellcheck` setting. Beside `enabled`, and in the same place, Claude Code accepts `checker` (`aspell`, `hunspell`, or `ispell`), `language` (a dictionary name), and `color` (the underline color). His version in `~/.claude/settings.json` looks like this:

```json
{
  "spellcheck": {
    "enabled": true,
    "checker": "hunspell",
    "language": "en_GB",
    "color": "yellow"
  }
}
```

Claude Code now runs hunspell with its `en_GB` dictionary and underlines in yellow. He can add any of the fields without the others. Hunspell must be on his `PATH`, because nothing is underlined when the program named in `checker` is missing.